The Release channel menu in Claude Desktop is the control for choosing which stream of builds the app receives. It sits on the System page of the desktop app's settings. Setting it to Latest moves the app to the opt-in channel that Anthropic announced on November 17, 2026, whose builds bring fixes sooner than Stable but can be less reliable.